**Q: I just turned on vim mode in Claude Code. Which delete commands actually work in the prompt box?**

With vim editing enabled (`/config` → Editor mode), NORMAL mode gives you these deletes:

- `x` removes one character.
- `dd` removes the line, and `D` removes everything up to the line's end.
- `dw`, `de` and `db` delete a word, to the end of the word, or backward.
- `dj` and `dk` take out the current line together with the one below or above it.
- `dgg` and `dG` delete from the current line to the first line or the last line.
- `df{char}` deletes through the next occurrence of a character, including it, while `dt{char}` stops just short of it. Both look only on the current line.

So `dt,` keeps the comma, and `df,` removes it too.